**If I put a lot of material in an Agent Skill, does Claude read all of it into context at the start?**

It does not. Agent Skills are filesystem-based, and that architecture allows progressive disclosure: Claude loads information in stages as it is needed instead of consuming context upfront.

A Skill can hold three types of content, and each loads at a different time:

1. **Metadata**, the `name` and `description`, is always loaded at startup.
2. **Instructions**, the body of `SKILL.md`, load when the Skill is triggered.
3. **Resources and code**, the bundled files, load as needed.

Only the first level is in context from the beginning, and bundled files cost no tokens until they are accessed.